The review window of the Model Context Protocol (MCP) release cycle is the period of scheduled Core Maintainer reviews, which opens 6 months before a specification release and closes at soft freeze, 2.5 months before it. It applies to all types of SEP (MCP proposals). The types differ in when they take effect. Process and Informational SEPs take effect after acceptance and implementation, independently of specification publication, and extensions follow their own publication lifecycle.